**One MCP server occasionally needs a broader scope than our `wag` credential carries. Can self-hosted Claude Managed Agents grant it on demand, and what's the catch?**

It can, through `allowed_step_up_scopes` in the `agent_identity.wag.authorization_servers` entry, which configures an OAuth authorization server for workload authorization grants. The field lists values beyond the credential's scope, and an MCP server requests them by returning an `insufficient_scope` error. The catch is reach. If the authorization server allows it, every MCP server under that entry can add those values to any agent's token, and no person approves the addition. The permission isn't limited to the one MCP server you have in mind, so review the entry's `urls` prefixes first. The field has no default.